**Conditions of an interleaved latency comparison**

An interleaved comparison runs the current Claude API setup and the changed one alternately within a single run. Four further conditions make it valid: both versions belong to that same run, both get the same tasks, the client sees what production sees, and the prompt cache is warm. An earlier number is never the baseline, since latency varies with traffic load and time of day.